Roughly 60% at the median (p50) and over 90% in the slowest cases (p95): these are the reductions in time-to-first-token, the wait before a user sees the first output, that Anthropic measured in its own testing. The baseline problem is that each session otherwise needs a container started first, even if no tool is ever called. The gain comes from letting Claude reason right away as the environment starts in parallel, and from not starting a container for sessions that use no tools. This is how Claude Managed Agents operates.